Anthropic's article "Building AI agents for financial services," published October 30, 2025, addresses how a financial institution should find its starting point for AI agents. It says the best agent initiatives begin by targeting the things that everyone already agrees need fixing. It also stresses clear metrics, for two reasons: they show whether the solution actually works, and they help build momentum for wider adoption.